# Worked example: add a file mid-session and collect the result

A developer has a running Claude Managed Agents (beta) session, `session`, and a file already uploaded through the Files API, `file`. The goal is to give the agent this extra input and retrieve what it produces. The code uses the Python SDK.

Because the session already exists, the file goes in through the session resources API:

```python
resource = client.beta.sessions.resources.add(
    session.id,
    type="file",
    file_id=file.id,
)
print(resource.id)  # "sesrsc_01ABC..."
```

The developer keeps `resource.id`, since that ID is what a later delete requires.

The agent is asked to write its result under `/mnt/session/outputs/`. Once the session goes idle, the developer lists the files scoped to it. The `scope_id` filter takes the session ID and needs the `managed-agents-2026-04-01` beta header, passed through `betas`:

```python
files = client.beta.files.list(
    scope_id=session.id,
    betas=["managed-agents-2026-04-01"],
)
for entry in files:
    print(entry.id, entry.filename)
```

Suppose the output is absent on the first try. That can happen, because outputs sometimes appear a few seconds after the session goes idle. The developer repeats the call after a short delay, and the file's presence in the list means that its upload is complete.

After checking from the printed names that the first entry is the wanted file, the developer downloads and saves it:

```python
content = client.files.download(files.data[0].id)
content.write_to_file("output.txt")
```

The download uses `client.files`, while the scoped listing uses `client.beta.files`.